**Why is `gen_ai.operation.name` missing on some `anthropic.model_request` spans, and `gen_ai.response.model` on others?**

Both gaps are expected in OpenTelemetry spans from the Claude API. On a model request span, `gen_ai.operation.name` has the value `chat`, except when the parent is the API request's span, such as `anthropic.messages.create`. In that case the parent carries the attribute and the model request span omits it. The two model attributes differ in meaning: `gen_ai.request.model` is the model that the model request asks for, and `gen_ai.response.model` is the model that ran it. The second is set only on spans for Messages API requests, so you won't find it on model requests in Managed Agents sessions.